Stitching drone photos of a construction site into a map takes about twelve minutes. The site manager asks the assistant for one, walks off, and the finished map's delivery to Claude comes back as a 404 error.

The assistant uses async tools on a message thread, the Claude Messages API beta feature (header `message-threads-2026-08-12`) that stores a conversation server-side for a short time. A thread expires 5 minutes after its last request, and each response that the API stores restarts those 5 minutes. A call that runs for minutes can therefore outlive its thread, and the request carrying the call's late result, its output delivered in a later turn, fails with `thread_not_found`.

The fix is a replay: send the whole conversation from your own copy, with the map result included, under `"thread": {"type": "create"}`. If this would happen to most late results, send the conversation without `thread`.